Last year Declan changed a plugin's identifier from `formatter` to `code-formatter` in his Claude Code marketplace. A rebrand now calls for `style-formatter`. He likes tidy files and plans to overwrite or delete the line that recorded the first change.

That line belongs to the `renames` map in `marketplace.json`, which maps each former plugin name to its current name. The map should be treated as append-only history. Old entries stay even after everyone has migrated. On a second rename, the maintainer adds a second entry rather than editing the first, because Claude Code follows the chain from the oldest name:

```json
"renames": {
  "formatter": "code-formatter",
  "code-formatter": "style-formatter"
}
```

A user who still has `formatter` enabled is led through `code-formatter` to `style-formatter`. Declan makes sure `style-formatter` is listed in `plugins` and checks the result with `claude plugin validate .`.